The model router for unified Chat and Cowork can be selected for built-in roles. In an `org_model_router_updated` record from Claude's compliance activity feed (`GET /v1/compliance/activities`), selection for Owner and Primary Owner is reported in `enabled_for_owners`, and selection for Admin is reported in `enabled_for_admins`. A null value means that the update left that selection untouched. Selecting the router for either group comes with `enabled` set to false, as in this excerpt:

```json
{
  "type": "org_model_router_updated",
  "enabled": false,
  "enabled_for_admins": true,
  "enabled_for_owners": null
}
```